Because a chart cannot be checked against the figures block while a table can, Anthropic's Claude for Manufacturing plugin repeats every charted value in a table directly beneath the chart. The charts themselves are generated in code as inline SVG, numbers included. Gridlines take the house token `--line`, the measured series takes `--accent`, and a partial day's marker takes `--warn`. These conventions apply to the trend charts in the Operations Command Center built by the morning-plant-pulse skill.